**Our scheduled check turned up a fingerprint no one remembers. Are we breached, or could there be a boring explanation?**

It could be boring. A certificate authority (CA) that nobody recognizes on a Claude Enterprise MCP tunnel's page may be an old CA that one of your installs still serves. Bring in an Owner and follow the "Revoke an unused certificate" procedure together, because it begins by ruling out that possibility.

What you do next depends on the result. If the check explains the CA, you have your answer. If the CA remains unexplained, also carry out the response to a compromised MCP tunnel. That holds even when the Owner has already revoked the CA. Notifying your Anthropic account team about a suspected compromise is among your organization's responsibilities too.